**The Five Forms of Claude for Lawyers**

Anthropic's guide to Claude for the legal industry says that Claude comes to lawyers in five forms: Claude Chat, Claude Cowork, Claude for Microsoft 365, Claude Platform and Claude Managed Agents. The first three serve all legal staff, and the last two serve the teams that build software.

*Claude Chat* is the Claude web and desktop app at Claude.ai, which also runs on mobile. It is a chat interface for drafting, research and analysis. Each conversation is its own session, so the guide considers it suited to one-off tasks rather than ongoing matters. New users often start there.

*Claude Cowork* is a desktop application in which Claude completes multi-step matters across local files and connected apps. It reads and writes local documents and calls services like iManage, NetDocuments, Box and Microsoft 365. A single task can run for minutes or hours, and the lawyer reviews the output once it is done.

*Claude for Microsoft 365* can be used in two ways. Add-ins from the Microsoft Marketplace place Claude inside Word, Outlook, Excel and PowerPoint, while the Microsoft 365 connector lets it search and analyze content in Outlook, Teams, SharePoint and OneDrive.

*Claude Platform* is Anthropic's API for organizations that build their own applications on Claude. Legal engineering teams and legal tech companies use it to embed Claude in contract lifecycle, e-discovery and matter management systems and in other internal software.

*Claude Managed Agents* lets a team hand any agent it builds on the Claude Platform to Anthropic, which runs it as a hosted service and handles the long-running sessions, scoped permissions and audit trail.